The Claude Enterprise IP allowlist (beta) keeps a user on an unlisted address out of the organization's apps, but that user's cloud scheduled tasks continue to start runs. Ending new runs for that one person therefore takes a separate action. Either remove the user from the organization, or take away any custom roles that give them the scheduled tasks permission.